**Code review: a launch script for Claude Code**

The author wants every session at `max` effort with ultracode, the setting that has Claude orchestrate dynamic workflows. The submitted script:

```bash
export CLAUDE_CODE_EFFORT_LEVEL=ultracode
claude --effort max
```

**Line 1.** `CLAUDE_CODE_EFFORT_LEVEL` does not accept `ultracode`, and the persisted `effortLevel` setting doesn't either. Ultracode has its own key, which can go in a settings file, be passed with `--settings`, or be sent in an Agent SDK control request.

**Line 2.** The variable is the right home for `max`. Picking `max` in a session holds for that session only, while `CLAUDE_CODE_EFFORT_LEVEL=max` keeps it across sessions. With a valid variable in place the flag is redundant, because Claude Code checks the environment variable first, an in-session pick (`/effort`, the `/model` picker, `applyFlagSettings()`) second, `--effort` third, settings fourth, and the model default last.

Suggested script:

```bash
export CLAUDE_CODE_EFFORT_LEVEL=max
claude
```

Suggested settings file entry:

```json
{
  "ultracode": true
}
```

**Version requirement.** Ultracode at a level other than `xhigh` needs Claude Code v2.1.284 or later. On those versions the `ultracode` setting leaves the effort level alone, and ultracode stays on at the level fixed by the variable or by an effort cap. Choosing a level in the slider or picker won't disable it.

**If someone swaps in `--effort ultracode`.** On a model without `xhigh`, or with workflows turned off, that flag starts the session with ultracode off, at the highest level the model and any cap permit, no higher than `xhigh`.